A streaming event's `Index` is what per-block state should be keyed and flushed by, according to the Anthropic C# SDK's contributor guide (CLAUDE.md). Flushing "everything accumulated so far" is the mistake it warns against. The guide adds a rule about usage figures: the cumulative usage fields on `message_delta` are nullable, and a null there shouldn't overwrite a value that came from `message_start`.